Analytics APIs report plugin usage for a Claude Enterprise organization: which plugins and skills its members use, and how often. The Plugins API does a different job, inventorying and managing plugins, and is not the place for usage questions. The coverage also differs for plugins that Anthropic publishes. The Plugins API does not inventory them, while the Analytics APIs do report their usage.